A marketer who wants Claude to write content, plan a campaign and then analyze how it performed across channels can find those jobs gathered in one plugin. Brand voice management and competitive analysis sit alongside content creation, campaign planning and performance reporting in the same package. That plugin is called Marketing, and it appears in the Claude plugin marketplace at claude.com.